An analyst at a consulting firm pulls a month of figures for a proposal-drafting skill in Word. One cell comes back empty, and he wonders how precise the others are before he quotes them.

His data comes from Get Skill Usage (`GET /v1/organizations/analytics/skills`) in the Claude API, open to Claude Enterprise organizations with a `read:analytics` API key. Under `office_metrics`, each Office product entry (`excel`, `outlook`, `powerpoint`, `word`) carries `distinct_session_skill_used_count`, the number of distinct Office Agent sessions in which the skill was used.

Two caveats apply. In date-range mode, which he selected by sending `starting_date` and `ending_date`, the count is approximate, with typical error under 2%. On aggregated rows where a distinct count cannot be computed, the value is null. He should label the monthly figures as approximate and display the empty cell as unavailable, since null does not report zero sessions.